Anthropic's anthropics/claude-desktop-buddy repository, a reference implementation of a device that connects to Claude over BLE (Bluetooth Low Energy), lists two kinds of contributions it will take. The first is a correction to `REFERENCE.md`, the protocol documentation, when it is wrong or unclear. The second is a fix for a bug that stops the reference from working as a reference, which CONTRIBUTING.md spells out as "it doesn't pair, doesn't render, crashes on boot."